# Comparison: Uptycs and Vanta, Two Ways to Ask Questions in Plain Language

Uptycs and Vanta both appear in Anthropic's Powered by Claude directory on claude.com, and both describe letting people work with data through ordinary language. They differ in the data involved, the way Claude is connected, and the results each company claims.

| | Uptycs | Vanta |
|---|---|---|
| Directory categories | Cybersecurity; Data and analytics | Cybersecurity |
| Role of Claude | Powers an AI security assistant | Connected through the Model Context Protocol |
| Language interaction | Natural conversation-driven investigations | A natural language interface for compliance data |

**Uptycs.** The company delivers a Claude-powered AI security assistant. Its platform brings CNAPP and XDR, two areas of security tooling that the listing names by abbreviation, together through one centralized security data lake, and this unification is what enables the conversational investigations. Uptycs claims that security teams using the assistant "detect threats faster, investigate deeper, and respond confidently", and that work which took hours of manual analysis shrinks to minutes.

**Vanta.** The link between Vanta and Claude is an integration via the Model Context Protocol. Through it, according to Vanta's listing, users can query audits, controls, and evidence directly, automate reporting, and accelerate audits. The listing says the result is trust management that is faster, more transparent, and accessible to technical and non-technical stakeholders alike.

The audiences named also differ. Uptycs speaks of security teams, while Vanta's listing speaks of users and of stakeholders both technical and non-technical. The speed and outcome statements in both entries are the claims of each company's listing.